**Search backend timed out mid-conversation**

*Hi! My Claude API app uses `claude-opus-5-6` with a knowledge base tool that returns `search_result` blocks. When the index goes down, my handler raises and the whole chat dies. What am I supposed to send instead?*

Catch the failure and answer the tool call with a plain text block that says what happened:

```json
{
  "type": "tool_result",
  "tool_use_id": "toolu_01A09q90qw90lq917835lq9",
  "content": [{ "type": "text", "text": "No results found." }]
}
```

The same approach covers a search that succeeds but matches nothing. Given that text, `claude-opus-5-6` explains the empty result to the user and the conversation carries on. Send the text block without any `search_result` beside it, since mixing the two types in one tool result returns a validation error.